**Am I right that `type` in the `anthropic_beta_claude_tag_bundle_targets` items only has two values?**

Yes, two values are available: "slack_channel" and "slack_workspace". The `type` attribute is a read-only String on each entry of `items`, the list of Bundle Targets that this data source in the Anthropic Terraform provider (`anthropics/anthropic`, public beta) returns. A Bundle Target records where a Bundle is attached, and the two values match the two kinds of Slack target, a channel or a workspace. Each entry also has the attributes `slack_channel_id` and `slack_workspace_id`, which hold the identifiers for those Slack objects.